"Find colleagues" is the third next action in the Apollo plugin's enrich-lead skill, offered once the contact card has been shown. It searches for more people at the same company as the enriched lead. The skill has Claude run the search with `mcp__claude_ai_Apollo_MCP__apollo_mixed_people_api_search`, setting the parameter `q_organization_domains_list` to that company.